**Q: What are my options for switching Claude Code's thinking on or off, for one session or for good?**

Extended thinking, the reasoning Claude emits before responding, has three controls:

* **This session:** press `Option+T` on macOS, or `Alt+T` on Windows and Linux.
* **Global default:** run `/config` and toggle thinking mode, which saves `alwaysThinkingEnabled` in `~/.claude/settings.json`.
* **Environment variable:** set `MAX_THINKING_TOKENS=0` to disable it.

Thinking can't be switched off on Opus 5.5 and later, Sonnet 5.5 and later, Haiku 5.5, or the Fable models. For those, the toggle and the `/config` row show `Thinking can't be turned off`, so change the effort level instead. On third-party providers such as Amazon Bedrock and Microsoft Foundry, models with adaptive reasoning may still think with thinking off.